# How to Set Up a Breakout Room Role Listener in the Zoom Windows Meeting SDK

These steps follow the C++ breakout rooms example in the meeting-sdk Windows skill of the partner-built Zoom plugin, published in Anthropic's knowledge-work-plugins GitHub repository. The SDK controls breakout rooms (BO) through roles, each with its own interface, and it hands those interfaces to an application through callbacks.

**1. Implement the event interface.** Managing breakout rooms begins with a class that implements `IMeetingBOControllerEvent`, which receives role assignment callbacks. The example includes the breakout rooms header and uses `ZOOM_SDK_NAMESPACE`.

**2. Store each pointer as it arrives.** This excerpt shows the pattern for the Creator role:

```cpp
#include <meeting_service_components/meeting_breakout_rooms_interface_v2.h>

using namespace ZOOM_SDK_NAMESPACE;

class BOControllerEventListener : public IMeetingBOControllerEvent {
public:
    void onHasCreatorRightsNotification(IBOCreator* pCreatorObj) override {
        m_boCreator = pCreatorObj;
    }
    // other callbacks omitted

    IBOCreator* GetCreator() { return m_boCreator; }

private:
    IBOCreator* m_boCreator = nullptr;
};
```

The example treats the other four roles the same way, through `onHasAdminRightsNotification(IBOAdmin*)`, `onHasAttendeeRightsNotification(IBOAttendee*)`, `onHasDataHelperRightsNotification(IBOData*)` and `onHasAssistantRightsNotification(IBOAssistant*)`. Each stored pointer is exposed by an accessor method: `GetAdmin()`, `GetAttendee()`, `GetData()` and `GetAssistant()`.

**3. Register the listener.** Obtain the breakout room controller from the meeting service, confirm that it is not null, and pass the listener to `SetEvent`:

```cpp
IMeetingBOController* boController = meetingService->GetMeetingBOController();
if (!boController) {
    std::cerr << "[BO] ERROR: Failed to get BO controller" << std::endl;
    return;
}

BOControllerEventListener* boListener = new BOControllerEventListener();
boController->SetEvent(boListener);
```

When `GetMeetingBOController()` returns null, the example prints an error and returns without creating a listener.